The reconciliation script at a language-learning app crashes on a sign-off event with an action it has never seen. It also cannot match events for one device-management control to today's results.

The daily Security posture check in the Compliance API handles both cases with set-aside rules, applied before stored attestation activities are compared with the endpoint's response.

Rule S1 covers actions. The check uses only activities whose `action` is `attested`, `changed`, `renewed`, `cleared`, or `lapsed`. An activity with any other `action` stays out of the whole check, and each new `action` value is flagged for review once.

Rule S2 covers the control identifier. A stored activity that names `mdm_cowork_required_organization` counts as one for `mdm_chat_required_organization`. The script should rewrite that identifier before it groups activities by control and picks the newest.